# Exercise: find the errors in a draft Linked billing registration

Linked billing (beta, Claude API) lets customers pay for a product's Claude usage through their own organization. The product is registered as an OAuth app in the Claude Console. An admin at a company called Ledgerlight drafted this plan. Find four errors.

> 1. On platform.claude.com/customers/oauth-apps, click **Create**.
> 2. Name the app "Claude Official by Ledgerlight".
> 3. Enter Anthropic's approval page as the redirect URI.
> 4. Clear **Bill and link to organizations**.
> 5. Leave the terms checkbox empty and click **Continue**.
> 6. Click **Skip for now** on the next two screens.

## Solution

**Step 2.** The name breaks two rules: it begins with "Claude" ("Anthropic" and look-alikes are barred there too), and it places "official" beside that name. Customers read the name when approving, so the product comes first, as in "Ledgerlight for Claude".

**Step 3.** The redirect URI belongs to Ledgerlight's own product. It is the address that receives the browser once a customer approves. It must follow the redirect URI rules, and the registration ties it to the app's client ID.

**Step 4.** That option, under **What the app can do**, has to be selected. It grants `billing:attribution`, the scope that lets the app bill customers.

**Step 5.** The admin must select **I accept Linked Billing Terms on behalf of** the organization, which accepts the Linked Billing Beta Terms.

Steps 1 and 6 are sound. Skipping the client authentication and **API authentication** screens still creates the app. Until those settings are filled in, the app's page warns about what to set up next.